Relying on §230 (Section 230) for AI-generated content is a contested position, according to Anthropic's claude-for-legal product-legal plugin. Because the US Supreme Court has taken cases in this area, the plugin's guidance is to check the latest developments. Both points, current as of May 2026, come from the "Section 230 status" entry in the platform and intermediary liability part of the plugin's currency watch file, `references/currency-watch.md`.